**Bug handling at etoro before and after its AI agents**

etoro, the trading and investing platform, rebuilt its mobile app and built a desktop platform largely with Claude in 2026, then applied the same way of working to its internal agents. Anthropic's case study on the company describes how detecting and repairing faults changed.

| Stage | Before | After |
|---|---|---|
| Finding production issues | Customer reports or manual log checks | Agents watch the logs and every release |
| Time to fix a bug, according to etoro | 48 hours | 2.5 hours |

On detection, the case study adds that most of what the agents find is fixed within hours. On repair, etoro describes the drop from 48 hours to 2.5 hours as bug fixing that is 19 times faster. The company also says that the most requested fixes reach users' phones in one to five days.

The case study describes a different arrangement for each of etoro's two products. In the new mobile app, an AI system named AutoFix picks up bugs and resolves them unattended. On etoro Edge, the customisable desktop workspace for active traders, the traders themselves report bugs from inside the platform, and most fixes land within a day. Edge also follows up with the trader: once a fix goes live, it asks whether the fix worked, and the case study says that nearly all traders answer yes.